The claude-quickstarts `browser-use-demo`, Anthropic's Docker-based demo of browser automation with Claude and Playwright, is modified in two steps. First, the developer edits `browser_use_demo/tools/browser.py` to add features or change behavior. Second, the developer rebuilds the Docker image. The demo also has a volume mount, which allows live updates to Python code.